**`client.messages.stream` with `get_final_message()` (Anthropic Python SDK)**

`client.messages.stream` streams a Claude response and is used in a `with` statement. Calling `stream.get_final_message()` inside it returns the complete message. The text is then gathered by joining `block.text` for every block in the message's `content` whose `type` is `"text"`. The Claude Cookbook applies this to a long slide deck narration from `claude-sonnet-5-5`, where `messages` is the list holding the user message.

```python
from anthropic import Anthropic

client = Anthropic()
MODEL_NAME = "claude-sonnet-5-5"

with client.messages.stream(model=MODEL_NAME, max_tokens=32000, messages=messages) as stream:
    narration_response = stream.get_final_message()

completion = "".join(block.text for block in narration_response.content if block.type == "text")
```